Corporate proxies on Windows sometimes drop a tunnel that is already established while Claude Code is still receiving a streamed reply. Claude Code's handling varies with the progress of the response, so it may end the turn, hold on to the output Claude generated so far, or send the request again. This kind of mid-stream disconnection, for which such a proxy is the most common cause, is reported as `Socket is closed`.